On Monday, a social media scheduling startup learns that its agent lost access to a connected tool sometime over the weekend. The developer opens the Console, adds credential refresh failures to the notification endpoint's list, and waits for the weekend's alert to show up so the failure can be dated. Nothing comes.

Claude Managed Agents webhooks deliver an event only to endpoints subscribed to its type at the moment the event is emitted. The `vault_credential.refresh_failed` event, which fires when an MCP OAuth vault credential fails to refresh, was emitted while nothing was subscribed, so it will never be delivered. Subscribing later does not backfill.

The new subscription covers future failures only. Types are chosen per `data.type` under **Manage -> Webhooks** in the Console, and the practical rule is to subscribe before the type is needed, for example before launching a feature that depends on it.